**Headers of Archive Environment (Claude API, beta)**

Archive Environment (`POST /v1/environments/{environment_id}/archive`), the beta Claude API endpoint for archiving an environment by ID, lists three headers, and each one is marked optional:

- `anthropic-version`, a string
- `anthropic-beta`, an array of `AnthropicBeta` values
- `anthropic-workspace-id`, a string

Of the three, only `anthropic-beta` has an array type. The example request for Claude Platform on AWS sends all three of them.